**Q: Got an email about activity on one of my Claude saved logins, and it wasn't me. What do I do?**

Take these three steps:

1. Go to Settings > Account and select "Log out of all devices." Claude then asks before using any login set to "Always allow," the mode that otherwise lets it sign in without asking.
2. Remove the login in Settings > Capabilities > Saved logins.
3. Change your password on the website itself.

Removing a login doesn't sign Claude out of a site where it's already signed in. Saved logins let Claude sign in to websites for you in its browser, and they are in beta, rolling out gradually on Pro, Max, and Ultra plans in the US.